**Identifying a Google Cloud key by its full resource name**

Project ID, region, key ring name, and key name all appear in the single string that identifies a Google Cloud KMS key to Claude Platform. For customer-managed encryption key (CMEK) setup, that whole string is passed as `key_name` with `"type": "gcp"` to the Python SDK method `client.organization.external_keys.create`, an Admin API call made with an `org:admin` access token. On Claude Models on Google Cloud (Anthropic managed), use that product's own steps.

```python
client = anthropic.Anthropic()

resource_name = "projects/<your-project-id>/locations/<region>/keyRings/<your-keyring-name>/cryptoKeys/<your-key-name>"
external_key = client.organization.external_keys.create(
    display_name="<friendly-name>",
    geo="us",
    provider_config={"type": "gcp", "key_name": resource_name},
)
```